**Q: Checking before I run this: in tau2-bench, do Claude model names need an `anthropic/` prefix?**

They do. τ²-bench, Sierra's open-source benchmark for agentic tool use, routes its model calls through LiteLLM, so Claude models are addressed as `anthropic/claude-<id>`. One example is `anthropic/claude-haiku-4-5`.

The same form applies to both model flags, `--agent-llm` for the agent and `--user-llm` for the simulated user it talks to. The smoke test in the setup guide of Anthropic's "Picking the Right Model" workshop shows the naming in use:

```bash
tau2 run \
  --domain airline \
  --agent-llm anthropic/claude-haiku-4-5 \
  --user-llm anthropic/claude-haiku-4-5 \
  --num-tasks 1 \
  --num-trials 1
```